Prompt caching, which lets the Claude API reuse a stored prompt prefix, suits detailed instruction sets. A cached prompt can hold extensive lists of instructions, procedures, and examples that fine-tune Claude's responses. Developers often include just an example or two, but with caching they can get even better performance by including 20+ diverse examples of high-quality answers.